Merged code in one repository is the only thing that a karaoke queue app's team wants talking to Claude from GitHub Actions. Their workaround is an `if` check in each workflow file that skips the step on other branches, and they would rather have Anthropic's side refuse those runs.

The federation rule in Workload Identity Federation (WIF) does this. WIF exchanges a run's GitHub identity token for a short-lived Anthropic access token only when the token's claims satisfy the rule's `match` block. Two settings split the work:

```json
"match": {
  "subject_prefix": "repo:your-org/your-repo:*",
  "audience": "https://api.anthropic.com",
  "claims": { "ref": "refs/heads/main" }
}
```

The `subject_prefix` names the repository, which shuts out the organization's other repositories. The `ref` claim names the branch, so neither pull-request runs nor feature branches match. A team that ships from a release branch puts that branch in `ref` in place of `main`.